A gym-booking service hands its login flow to an outside authentication vendor, so the browser returns to an address on the vendor's domain after sign-in. The developer can't edit that vendor's DNS and fears that this blocks launching Claude account login.

It doesn't. To publish a Sign in with Claude OAuth app, which is a beta feature, you prove only the homepage's domain. A redirect URI, the address that the browser returns to, can be on another domain, such as an authentication vendor's.

The gym service registers the vendor's redirect URI, sets its own homepage, and adds the TXT record from the Claude Console's **Prove your domain** step to its own DNS. Timing matters: every needed redirect URI should be registered before publishing. Once the app is live, a new URI that isn't local must be on a proven domain.